A driving instructor waited twenty minutes for a student who never arrived. She wants to record the absence. She also once marked the wrong student as absent, so she asks whether such a record can be checked and removed.

The Calendly listing in the Claude marketplace includes three tools for invitee no-shows, that is, invited people who did not turn up:

```
meetings-create_invitee_no_show
meetings-get_invitee_no_show
meetings-delete_invitee_no_show
```

The verbs in the names answer her questions. One tool creates a no-show, one gets it, and one deletes it, so recording, checking and removing each have a matching name. All three carry the `meetings-` prefix, which they share with Calendly's event tools such as `meetings-list_events`. To reach them she adds Calendly to Claude with the listing's "Add to Claude" link.